A car rental company's nightly script asks its agent server which sandbox options each environment offers. It worked against self-hosted Claude Managed Agents 0.18.0 and gets a `400` error on 0.20.0.

In 0.20.0, four read routes under `/cma-server/` began requiring another beta value:

- `sessions/{id}/sandbox`
- `sessions/{id}/egress`
- `environments/{id}/sandbox_options`
- `admin/model_requests/{message_id}`

Each request to one of these routes must include `self-hosted-2026-12-01` in its `anthropic-beta` header, or the read returns `400`:

```
anthropic-beta: self-hosted-2026-12-01
```

The value goes on those individual requests and stays out of the client's default headers. Timing depends on the starting release. A deployment on 0.18.0 can make the change ahead of the maintenance window, while one running 0.17.0 or earlier should add the value only after the upgrade.